Amara builds a help assistant for a manufacturer with hundreds of equipment manuals. Her code attaches the same manuals to every request, and managing those uploads has become the most tedious part of the project.

The Files API on the Anthropic API, announced in public beta on May 22, 2025, changes how developers store and access documents when building with Claude. Instead of managing file uploads in every request, a developer uploads documents once and references them repeatedly across conversations. Amara would upload each manual a single time, then refer to it in later conversations. Anthropic says this streamlines development workflows, particularly for applications that work with large document sets such as knowledge bases, technical documentation or datasets. A library of equipment manuals is a case of technical documentation.